**`@claude review` vs `@claude review always`: any cost difference?**

Yes, depending on the repository's **Review runs** setting in Claude Code Review. Commenting `@claude review` on a pull request gets you one review, and later pushes aren't subscribed.

`@claude review always` subscribes the pull request to push-triggered reviews. Where **Review runs** is **Once after PR creation** or **Manual (@claude review)**, that means every push after the comment adds cost. Where it's **After every push**, pushes were already triggering reviews, so the comment leaves the per-push cost as it was.

For a one-time look at a pull request, use the plain command:

```text
@claude review
```